# Lab exercise: your first custom Skill in Claude Code

In this exercise you give Claude Code a reusable set of instructions for writing changelog entries. Such a package is called an Agent Skill.

**Step 1. Pick a location.** Claude Code has two homes for custom Skills. A personal Skill goes under `~/.claude/skills/`, and a project Skill goes under `.claude/skills/`. Changelog rules belong to one codebase, so use the project location.

**Step 2. Create a directory containing `SKILL.md`.** Save this as `.claude/skills/changelog-entry/SKILL.md`:

```markdown
---
name: changelog-entry
description: Writes changelog entries in this project's format. Use when the user asks for a changelog entry or a summary of a change.
---

# Changelog Entry

## Instructions
Write one line per change, starting with a verb.
```

**Step 3. Check the description.** At startup a Skill is represented in the system prompt by its name and description alone, so the description has to cover both what the Skill does and when it applies. Compare yours with this model line: `pdf-processing - Extract text and tables from PDF files, fill forms, merge documents. Use when working with PDF files or when the user mentions PDFs, forms, or document extraction.`

**Step 4. Ask for a changelog entry.** No API upload comes first. Claude Code discovers the directory and uses the Skill automatically.

**Discussion.** Your Skill sits alongside the commands and Skills that ship with Claude Code, one of which is the open-source Claude API skill. Do not expect the pre-built document Skills among them: PowerPoint, Excel, Word and PDF are not available in Claude Code.